A museum's audio-guide app lets visitors ask Claude about paintings, using curators' catalog entries supplied in the prompt. One visitor reports an answer with a confident date for a portrait that appears nowhere in the catalog. The developer needs to cut down on these hallucinations, meaning claims that Claude states without a factual basis.

Anthropic names three ways to minimize hallucinations in Claude's outputs. The first is allowing uncertainty, so the museum's prompt would let Claude say that it is unsure of a date. The second is grounding responses in direct quotes, here the exact wording of the catalog entry. The third is verifying claims with citations, so a statement about the portrait can be checked against the passage that supports it. These methods minimize hallucinations, which is a reduction and carries no promise that every invented detail disappears.